# Worked Example: Pricing a Bare Request with quote-build

Suppose an estimator using the Claude for Manufacturing plugin types "price this job", names a part and a quantity, and pastes some cost figures. In this illustration nothing is connected, and the intake form, planning export, prior quotes and quote template are all absent. The quote-build skill is designed to work without any connector, and it specifies a response to each of these four gaps.

**Gap 1: the intake form.** The request itself becomes a minimal intake. Part and quantity are recorded exactly as the estimator stated them. All remaining fields are null and go on the missing register, the list of what has not been supplied. The quote is built from the best basis available, and that basis is labelled. If the plant has recorded a placeholder rate, the skill treats it as a set rate.

**Gap 2: the planning export.** This export is what the skill reads for shop load when it checks a promised date. Without it, a stated lead time is quoted with the explicit caveat "not checked against shop load".

**Gap 3: prior quotes.** Claude is directed to say that no precedent exists for this customer. The empty history is not to be interpreted as evidence of a new relationship.

**Gap 4: the plant's template.** A quote is a controlled document that normally uses the plant's own template. Here a neutral structure is used instead, one that still covers every required section, with a flag that the controlled template was unavailable.

The draft then waits, because nothing reaches a customer until the estimator releases it.